**A low agentic search score with no errors in the log**

Suppose a full DeepSearchQA or BrowseComp run on the Messages API finishes without a single exception but scores well below expectations. One place to look is the per-question transcript, which the Claude Cookbook's Python harness returns as `result["transcript"]`. Code-execution cells there that print `rate_limit_error` or `too_many_requests` point to silent server-tool throttling: the run hit the rate limits on server tools, which the API reports inside the response and not as an API error.